**How deep does a chat delete reach into cloud sessions?**

*Say a chat in the unified Claude experience kicked off a session in the cloud, and that session started another. I call Delete chat through the Compliance API. Which of the two disappears?*

The first one. For a chat in the unified Claude experience, Delete chat also deletes the sessions in the cloud that were started for that chat. The cascade goes no further: a session started by one of those sessions is not deleted, so your second session survives the call. Like the other delete endpoints for Claude Enterprise organizations, this one needs a Compliance Access Key with `delete:compliance_user_data`, and whatever it does delete is gone permanently.